**Q: I ran the check script in Anthropic's financial-services repo, committed, and my plugin's version number changed by itself. What did that, and will it go up with every commit?**

That was the `pre-commit` hook. In anthropics/financial-services, `check.py` installs it on its own, with no Husky or Node involved:

```
git config core.hooksPath .githooks
```

The hook patch-bumps the `version` in a plugin's `.claude-plugin/plugin.json` so that your branch ends up exactly one patch ahead of `main`. The bump happens once, not per commit, so further commits on the branch don't keep raising it. The number matters because a plugin's `version` gates update delivery to users who already have the plugin installed.